# Worked example: rolling out a token-protected plugin in Claude Code

A platform team lists three plugins in its marketplace. The `marketplace.json` entry for `my-plugin` sets `headersHelper`, a command that Claude Code (v2.1.238 or later) runs to generate HTTP headers for that plugin's archive download. `code-formatter` has no such command, and `release-tools` declares `my-plugin` as a dependency.

**Bulk install.** Priya installs `my-plugin` and `code-formatter` together. `code-formatter` installs. Claude Code refuses `my-plugin` and points her to that plugin's own view in `/plugin`. An install started from a plugin suggestion would have ended in the same refusal.

**Dependency install.** She tries `release-tools` next. `my-plugin` is refused again, this time as a dependency, and `release-tools` fails. It can't install until she installs `my-plugin` by itself.

**Single install.** Priya opens the view for `my-plugin` in `/plugin`. Claude Code shows the helper command and the archive URL, and runs the command once she accepts. She would have met the same prompt with `claude plugin install` or `claude plugin update` in her shell, or in the **Manage plugins** dialog of the VS Code extension at version 2.1.290 or later. `release-tools` can now install.

**Background update.** The team publishes a new version. Auto-update doesn't run the command. Claude Code lists `my-plugin` in the Errors tab of `/plugin`, which tells Priya to update it herself. The same listing appears at session start for a plugin whose archive was never downloaded.

One rule explains the refusals. Outside a single-plugin install or update, Claude Code neither executes an entry's command nor fetches its archive, and the plugin stays as it was: at its installed version, or not installed.